Owen, a market researcher, has condensed weeks of work onto one page for his managing director. He is uneasy about everything left out: how the data was gathered, the full tables, the list of documents he relied on. Someone on the director's team will ask for them.

The executive-briefing skill in Anthropic's claude-agent-sdk-demos repository handles this with a second file. It tells Claude to put detailed information in a separate appendix file that contains:

- the full methodology
- complete data tables
- source documentation
- technical details
- extended analysis

The briefing itself follows a one-page format, and the skill's style guidelines say to link to an appendix instead of including lengthy background. For Owen, the director gets the single page with a brief citation list, and the colleague who wants methods and complete tables opens the appendix file.